Reporting on an entire Common Room workspace means listing the Persona objects that represent teams, unfiltered and with limit 1000, and passing each id whose `parentId` is null. Admins and owners have the access to query any team. A manager does not: queries outside their own teams and sub-teams are denied. These access rules and the workspace-wide procedure are stated in manager-report, a skill in the Common Room plugin.